When a department head at a credit union goes on leave, an automation is supposed to promote a deputy so that someone can still administer the Claude Enterprise (claude.ai) organization, then demote the deputy afterward.

The Admin API cannot do either step. Claude Enterprise has five organization roles: `user`, `managed`, `owner`, `membership_admin` and `primary_owner`. The API assigns only `user` and `managed`, whether on invite creation or on a role update through `POST /v1/organizations/users/{user_id}`. The three administrative roles, `owner`, `membership_admin` and `primary_owner`, are assigned in claude.ai organization settings.

The restriction also covers people who already hold one of those three roles: the API can neither modify nor remove them. A role update that assigns an administrative role, or that targets an administrative member, returns 400. The automation can open a ticket asking a person to make the change in claude.ai organization settings.